The /decision-log skill, a custom skill saved in Claude Cowork, carries your entry format, your sign-off rules and your log location. Sharing it with teammates lets anyone on the team turn a thread into a log entry the same way. The running decision log stays consistent as a result, no matter who captures a given decision.